**Which escape sequence a Claude Code hook can send to your terminal**

Notifying Kitty from a Claude Code hook takes OSC `99`; urxvt, Ghostty, and Warp read OSC `777`; iTerm2, ConEmu, Windows Terminal, and WezTerm use OSC `9`, with `9;4` for taskbar progress. Window and icon titles use OSC `0`, `1`, or `2`, and a bare BEL is permitted. Several sequences may share one string, ending in BEL or ST. Clipboard writes (OSC 52), hyperlinks (OSC 8), OSC 1337, OSC palette sequences, and CSI cursor or color sequences aren't allowed, and any disallowed content makes Claude Code ignore the field. These rules form the allowlist of `terminalSequence`.